spec-adopt is a skill in SpecSheriff, the Claude marketplace plugin for spec-anchored development. It does two jobs with material a project already has. First, it turns existing documents, such as a specification, requirements or design notes, into nodes of the specification. Second, it binds the project's existing code and tests to the rules with SpecTags.